A paralegal at a shipping firm is asked to compare how courts in several countries have treated the same kind of contract dispute. She already works in Claude and dreads opening a separate national database for every country on her list.

Legal Data Hunter, a plugin in the Claude marketplace, is aimed at this kind of cross-border work. According to its listing, it gives Claude access to 23M+ legal documents from 160+ jurisdictions, and all of that comes through one MCP server, the single connection that exposes the plugin's tools to Claude. For her, that means one integration covers the listed jurisdictions instead of one per country. She starts from the plugin's marketplace page, which has an "Add to Claude" button. The document and jurisdiction counts are Legal Data Hunter's own figures.